**Documents and records in Claude for Manufacturing**

Claude for Manufacturing is a plugin in the GitHub repository anthropics/claude-plugins-official. Its file `shared/replies.md` applies to every skill in the plugin. It lays down four rules, on documents, records, memory and names, about what goes in front of the person and where things are kept. The distinction between a document and a record governs much of what a reply looks like.

A *document* is something a person reads, signs or sends. The examples are the quote, the cost sheet, the NCR (nonconformance report), the 8D, the RFQ (request for quotation) package, an email draft, the morning report and the intake form. Skills are told to print a document in the reply, in full; reports have their own exception when a full page was written. Keeping a copy in a file as well is acceptable, but offering a file in place of the reply is not, because the person reads the reply and every delimited block and outbound check lives there.

A *record* is a handoff to another skill or to a store. Contract payloads such as a downtime record or a geometry estimate count, along with register rows, pulse day records, supplier bid records, selection records and sourcing-event rows. A record is never pasted into the reply as a raw YAML or JSON block. The stated reason is that a quality manager, a buyer or an estimator should not have to read 150 lines of field names to learn what happened. A person who says "show me the YAML" does get the raw record.

When a session has no write access and the record cannot be saved, the skill prints all of it as a table rather than a code block, marked *not stored — paste this back next time*.